An instruction such as "leave out the treatment name" has a purpose Claude might not guess, so a developer adds the reason: other people can see a text on a locked phone. That rule of explaining non-obvious instructions is one half of how to phrase a prompt for a Claude Platform app. The other half is matching the form to the part. Descriptions of the situation go in as facts, since they are context, while directions about shape and limits go in as instructions, since they are output format and constraints.